**Discovery or explicit endpoints for Claude Desktop bootstrap sign-in**

There are two ways to tell Claude Desktop where an identity provider lives for sign-in to a bootstrap server, the HTTPS endpoint that returns per-user configuration. One is to name an HTTPS issuer that supports OpenID Connect discovery. The other is to give the authorization endpoint and the token endpoint directly, as a pair of HTTPS addresses that apply when the issuer is absent. Inside the `bootstrapOidc` object (version 1.10628.0 onward), the first option is `issuer` and the second is `authorizationUrl` together with `tokenUrl`.